Settings that affect the prompt should be chosen at the start of a cached Claude API conversation and left alone until it ends. That applies to the active `anthropic-beta` headers as well as `output_format`, `output_config`, `context_management`, `thinking` and `tool_choice`. Manual prompt caching troubleshooting is the fallback when the problem continues anyway. Together these form the remedy when cache diagnostics returns a `cache_miss_reason` of type `unavailable`.